**Streaming change in AWS SDK package 0.5.0 (TypeScript)**

Version 0.5.0 of the AWS SDK package in Anthropic's TypeScript SDK repository (`packages/aws-sdk` in `anthropic-sdk-typescript`) came out on 2026-06-18 with a single feature, which applied to streaming. It made the stream lazily parse partial tool JSON input. Partial tool JSON input is a tool call's JSON input while it is still incomplete, and lazy parsing means that the parsing is deferred rather than done eagerly.